**Q: IT admin here. My understanding is that Claude Science agents can't reach the network unless a person permits it. Correct?**

That is correct. Claude Science has an OS-level sandbox underneath it with deny-by-default network egress, so outbound traffic is blocked unless it has been allowed. Network grants go through a human-approval broker, the component that requires a person's sign-off on certain actions.

The broker gates seven things in total: code execution, network grants, host file access, deletions, MCP tools, remote compute and skill persistence. An agent that wants to delete something, use remote compute or persist a skill therefore passes through the same broker as one asking for network access.